`/analyze-option-vol` is a command in the LSEG Financial Analytics Plugin, a partner-built plugin kept in Anthropic's `anthropics/financial-services` GitHub repository. It analyzes the volatility environment for an underlying, meaning the asset an option is written on. The command does this in three ways: it generates the volatility surface, prices options with full Greeks (the sensitivities of an option's price), and compares implied volatility with realized volatility. Its data comes from LSEG volatility surface, option pricing and historical data tools.